**How to collect role and input details for a Zoom Meeting SDK report**

These steps follow the Meeting SDK triage intake in the Zoom plugin, a partner-built Claude plugin in the anthropics/knowledge-work-plugins repository. They cover how the user enters the meeting and which values the integration uses.

**Establish the role.** Ask whether the user is joining or starting the meeting. Joining as an attendee corresponds to `role=0`, and starting as host corresponds to `role=1`. When the answer is host, ask whether the developer has a ZAK (Zoom Access Key), which starting as host needs when the platform or SDK flow requires it.

**Request the values by copy and paste.** The intake wants exact values and formats, with secrets redacted:

- `meetingNumber`, which should be digits only
- `passcode` / `password`
- `userName`
- `sdkKey`, which is OK to share

**Check the passcode key on Web Client View.** Client View is the CDN form of the web SDK that uses `ZoomMtg.*`. If the developer is on it, confirm that the passcode went in under the key name `passWord`.

**Ask for the signature code.** Request the server-side code that generates the signature, together with the payload fields it uses: `mn`, `role`, `iat`, `exp` and `tokenExp`.